A bug-triage bot for a mobile game studio sorts its saved notes into `open` and `fixed` folders. To relocate a note, the developer planned a three-step routine: read it, write a copy, remove the original.

A single command does this in the Claude API memory tool, which gives models such as `claude-opus-5-6` files that last across sessions. The `rename` command both renames and moves, works on files and directories, and takes `old_path` and `new_path`:

```json
{
  "command": "rename",
  "old_path": "/memories/open/login-crash.txt",
  "new_path": "/memories/fixed/login-crash.txt"
}
```

The studio's handler performs the move and returns the recommended confirmation, `Successfully renamed {old_path} to {new_path}`. It should refuse one request: a `rename` whose `old_path` is the `/memories` root, because the tool description tells Claude that this directory cannot be renamed.